**Worked example: a thread test that showed nothing, and the corrected test**

A team runs a tool-using agent on the Claude API from a site with a slow uplink. Each task takes many model calls over one growing conversation. Every call pays its own time to first token (TTFT, the delay until output begins), and for multi-turn agents the call count is often what dominates latency. The team has already worked on that term by cutting calls and overlapping the ones it could. It now tries a message thread, the `thread` request field that lets calls after the first send only new messages.

**First attempt.** An engineer runs the agent from a fast office connection, starts the timer once the request has gone out, and averages TTFT over all successful calls. The threaded and unthreaded versions look alike.

**What was wrong.** The timer started after the upload, and the connection was not the one production uses. Both choices exclude the cost that a thread removes. The average also included first calls, which a thread cannot speed up, and it left out the calls that failed.

**Second attempt.** The engineer makes these changes:

- The clock starts before the request is sent.
- The run goes over production's uplink.
- TTFT is read only over calls after each conversation's first.
- Failed continues (follow-up calls on the thread that could not go on) and retries are counted in.
- Request bytes per call are logged beside the seconds.

The bytes column matters because seconds shift with traffic load, time of day and the network, while bytes vary far less. The corrected report shows both columns together.